**The user attached a PDF, but the flagged message shows a placeholder. Did my read fail?** The thinking blocks are gone too, and one link lost its path.

Your read worked. The Safety Cases API (beta, part of the Compliance API) returns the stored request and response in `details.content`, and that content isn't an exact copy of the original exchange. Anthropic makes four kinds of change:

- An image or a document can be replaced with resized images or a placeholder.
- Thinking blocks are removed.
- Some URLs are cut to their host.
- MCP server tokens are redacted.

All three things you noticed are on that list. Expect them whenever you read the flagged messages that a Safety Case, the review Anthropic sends your team, lists in `transcripts`.